**What to send with a new RBAC Group order for Claude Code managed settings**

Submitting a new precedence order for the RBAC Groups that have Claude Code managed settings involves sending back a version string for the order. The string is opaque, and it takes a different value each time the order in `rbac_group_order` changes. A Claude Enterprise organization obtains it from the beta Claude API endpoint Get Claude Code Managed Settings Configuration, whose response carries it in the field `rbac_group_order_version`.